Work that runs on Claude Managed Agents cannot be submitted as a batch, since batch processing is not available for that product. When a developer wants to queue a large volume of Claude calls and collect the results later, those calls have to be Messages API requests. Requests of that kind go to the Message Batches API at `/v1/messages/batches`, which is the API that implements batch processing.